**Which TheySaid plugin tools set up and run a usability test?**

The TheySaid plugin for Claude, which runs AI usability tests on live apps, prototypes and designs, lists seven tools whose names concern setting up and running tests. Three have names about starting a test: `propose_usability_test`, `launch_usability_test` and `relaunch_usability_test`. Two refer to a design snapshot: `prepare_design_snapshot` and `check_design_snapshot`. The remaining two, `get_test_status` and `get_test_results`, match the plugin's stated ability to check a test's status and explore its results from within the conversation. These seven are part of a longer tool list that also covers projects and analysis.